**Signed JWT** is the choice on the **Credentials** tab of the Keycloak client that represents a self-hosted Claude Managed Agents deployment. On the **Keys** tab, the deployment's key set is imported as a **JSON Web Key Set**. The same client has **Client authentication** on, uses **JWT Authorization Grant** as its only flow, and allows the identity provider that was added for the deployment. Its client ID must be something other than the deployment's issuer URL.